A front-end developer is building a sandbox form with two dropdowns, one for a patient's gender and one for the state of a test result. She wants the options to match what the server will accept.

The fhir-developer-skill in Anthropic's anthropics/healthcare repository lists FHIR value sets, the fixed lists of values that a field may take. Patient.gender has four values:

`male | female | other | unknown`

Observation.status has eight:

`registered | preliminary | final | amended | corrected | cancelled | entered-in-error | unknown`

Each dropdown should submit these strings as written, including the hyphens in `entered-in-error` and the double "l" in `cancelled`. A value outside the list, such as "done" for an Observation's status, is an invalid enum value, and the skill says that invalid enum values must return `422 Unprocessable Entity`.